**The fields of a custom tool definition**

A custom tool on Claude Managed Agents (beta) is declared with `"type": "custom"` and three more fields: `name`, `description` and `input_schema`. It sits in the agent's `tools` array next to the built-in toolset entry, as this Python example shows:

```python
tools = [
    {"type": "agent_toolset_20260401", "default_config": {"enabled": False}},
    {
        "type": "custom",
        "name": "lookup_order",
        "description": "Look up one order by its ID. Returns the status, the items, and the delivery date.",
        "input_schema": {
            "type": "object",
            "properties": {
                "order_id": {
                    "type": "string",
                    "description": "The order ID from the ticket",
                },
            },
            "required": ["order_id"],
        },
    },
]
```

Execution happens in your application. That code has to validate the input of every call and restrict what the tool can touch.